**Q: Our request spans lost `response.model_output` after a Claude Code upgrade. We use detailed beta tracing and have `OTEL_LOG_ASSISTANT_RESPONSES=0`. I thought that variable had nothing to do with spans?**

It does now. Claude Code 2.1.354 (December 21, 2026) changed detailed beta tracing so that `OTEL_LOG_ASSISTANT_RESPONSES=0` also leaves the `response.model_output` attribute off request spans. To keep the attribute, either unset the variable or set it to `1`:

```bash
unset OTEL_LOG_ASSISTANT_RESPONSES
# or
export OTEL_LOG_ASSISTANT_RESPONSES=1
```

If you'd rather have the attribute left off, keep the value at `0`. This applies to detailed tracing, which is a beta feature, in version 2.1.354 and later.